A missing section file stops the final assembly of a protocol in Anthropic's clinical-trial-protocol skill. If `waypoints/02_protocol_foundation.md`, `waypoints/03_protocol_intervention.md` or `waypoints/04_protocol_operations.md` is absent, Claude is instructed to display an error beginning as follows, ask that Steps 2, 3 and 4 be completed, and exit:

```
Error: Required protocol section files not found.
```

An unfinished Step 4 also ends the run with an error, detected when `step_4_status` in `waypoints/02_protocol_metadata.json` is anything other than "completed". Both checks open Step 5, the concatenation step, in the anthropics/healthcare repository.